The `id` on a parsed Claude Managed Agents webhook event, read as `event.id` in Python, belongs to the event and not to the delivery attempt, so every retry carries the same value. A handler records each ID it processes. When an ID shows up again, the handler acknowledges with 204 and does nothing else. Here `seen_event_ids` is a collection kept by the application, inside a Flask route:

```python
if event.id in seen_event_ids:
    return "", 204
seen_event_ids.add(event.id)
```